**Compliance API, list of retrievable data?**

Six kinds of data: activity, chats, files, projects, session transcripts, and users. Anthropic's Compliance API returns these for audit and export, and it serves security, legal, and compliance teams at Claude Enterprise organizations. Your side starts every exchange by calling Anthropic's API, and the retrieval happens after the events have taken place. That makes it the tool for looking back at what occurred. It's distinct from Inference hooks, the Claude Enterprise feature that acts inline: there, Anthropic asks your organization's own AI security server to allow or deny a request before inference runs.